`notes_last_updated` is the HubSpot deal field that the `crm-autopilot` skill in Anthropic's Small Business plugin reads to detect stale deals. The skill's reference file, `hubspot-fields.md`, identifies it as HubSpot's "Last Activity Date" on the deal object. That file adds a warning: it states that there is no `hs_lastactivitydate` property and tells the skill not to look for one.